Identical wording on two admin pages convinced an engineer at a drone surveying company that both of Claude's links to its flight logs needed the same update script. Each page read "Use connect tokens for this tunnel".

On an MCP tunnel's page in Claude Enterprise, that text, or a **Beta token**, doesn't identify the starting point alone. Two different setups show it. One is a `3.0.0-alpha` release of the Helm chart, which follows the procedure for upgrading an alpha release. The other is release 3.0.0 or later that was upgraded from alpha, which follows the regular upgrade to a new release.

So the engineer first establishes which release each install runs, reads the research preview checks, and picks a procedure per tunnel. On release 3.0.0 or later, the **Beta token** isn't rotated for an upgrade, because that disconnects the tunnel clients using it.